Weighted Reciprocal Rank Fusion is how the Claude Cookbook guide "Enhancing RAG with contextual retrieval" (September 13, 2024) merges semantic and BM25 keyword results in its Python function `retrieve_advanced`. A chunk earns one term per list in which it appears: the list's weight times the reciprocal of its one-based rank. Raw similarity values and raw BM25 scores play no part.

```python
score = 0
if chunk_id in ranked_chunk_ids:
    index = ranked_chunk_ids.index(chunk_id)
    score += semantic_weight * (1 / (index + 1))
if chunk_id in ranked_bm25_chunk_ids:
    index = ranked_bm25_chunk_ids.index(chunk_id)
    score += bm25_weight * (1 / (index + 1))
```